# Runbook review: seat changes in a Claude Enterprise organization

An IT team submitted a draft runbook for managing Claude Enterprise seats. The reviewer's comments follow each draft entry.

**Draft:** "To suspend someone's access, remove them from the organization and invite them again later."

**Comment:** Unassign the seat instead. In **Organization settings > Members**, find the member, click the dropdown under **Tier** and select "No seat assigned." The member stays in the organization, cannot use Claude and does not count toward the seat limit.

**Draft:** "To restore access, send a new invitation."

**Comment:** An unassigned member is still in the organization. Return to the same **Tier** dropdown and, on a plan with the single Enterprise seat, select "Enterprise seat."

**Draft:** "Members created by JIT or SCIM provisioning cannot be edited by hand."

**Comment:** Incorrect. After provisioning, Admins and above can adjust such a member's status on the Members page, which includes taking away the seat assignment.

**Draft:** "On our legacy plan with Chat and Chat + Claude Code seats, when every Chat + Claude Code seat is in use, buy an extra one to swap two people."

**Comment:** No purchase is needed. Call the person leaving Chat + Claude Code User A and the person on Chat User B, then work in this order on the Members page:

1. Change User A to "No seat assigned," which frees one Chat + Claude Code seat.
2. Change User B to "Chat + Claude Code."
3. Change User A to "Chat."